**Programmatic tool calling for search agents, and its limit with interactive tools**

Programmatic tool calling on the Claude API lets Claude invoke tools from code that runs in a code execution container, using tool version `code_execution_20260120` or later. Agentic search and retrieval is among its strong fits, because such work consists largely of issuing queries repeatedly and filtering what comes back. Among its weak fits are tools that require immediate user feedback between calls. A retrieval agent that refines queries and sifts results is therefore a good candidate, while a tool flow that needs a person's reaction right after each call is not.